At a wholesale bakery, Claude operates a desktop ordering program, and the owner wants to be asked before flour is actually ordered. The `confirm` option does this job. Both the browser and computer toolsets (beta, Python and TypeScript SDKs) accept it as the callable that approves or refuses each call.

For a computer call, `confirm` receives the tool and its input and never the screen. It can't tell whether a `left_click` at some point hits "Place order" or empty space, so you gate by tool:

```python
from anthropic.tools.computer import BetaComputerConfirmContext

ASK_FIRST = {"type", "key", "hold_key", "left_click"}

def confirm(context: BetaComputerConfirmContext) -> bool:
    if context.member not in ASK_FIRST:
        return True
    return ask_user(f'Allow "{context.member}"?')
```

Here `ask_user` is your own function and `context.member` is the tool's name. This version approves every unlisted tool, including other click types. A refused call gets an error result, and the run continues.